**Questions and answers on goal-based loops in Claude Code**

These answers follow the June 30, 2026 article "Loop engineering: Getting started with loops" by Delba de Oliveira and Michael Segner.

*What does the user give up in a goal-based loop?*
The stop condition. The article's summary says this type fits when you know what done looks like, and it names `/goal` as the tool to reach for.

*How does the loop decide to end?*
Each time Claude tries to stop, an evaluator model checks the condition and sends Claude back to work until the goal is met or a user-defined number of turns is reached. The article's example is:

```
/goal get the homepage Lighthouse score to 90 or above, stop after 5 tries.
```

*Why does a precise goal matter for token usage?*
Clear success and stop criteria are one of the boundaries the authors recommend for managing tokens. Being specific about what done looks like lets Claude reach the solution sooner, though the authors add "but not too soon."

*Can the run be checked partway through?*
Yes. Typing `/goal` with no arguments shows how many turns have passed and how many tokens have been used so far.

*How does someone know a task is ready for this?*
The authors suggest choosing one task where you are the bottleneck and asking which piece could be handed off. "Is the goal clear enough?" is one of their three questions. The other two ask whether you can write the verification check and whether the work arrives on a schedule. They then advise running the loop, watching where it stalls or over-reaches, and iterating.